**Q: I'm pretty new to building valuation models, and a colleague told me that #VALUE! in my DCF workbook probably means there's text sitting where a number should be. Is she right?**

She is. The DCF Model Troubleshooting Guide, which Anthropic includes in the dcf-model skill of its anthropics/financial-services GitHub repository, explains #VALUE! as a wrong data type in a calculation, specifically text instead of a number. The solution it gives is to verify that all inputs are formatted as numbers. In practice, that means going through the input cells that feed the failing formula and confirming that each one is formatted as a number and is not text.